A medical writer has reached the part of a device trial protocol that describes who will take part, and she has drafted an introductory paragraph to place right under the main heading.

In the NIH/FDA protocol template that ships with the clinical-trial-protocol skill in Anthropic's anthropics/healthcare repository, that paragraph belongs lower down. Section 5, Study Population, says: "No text is to be entered in this section; rather it should be included under the relevant subheadings below." The subsections, such as 5.1 Inclusion Criteria and 5.2 Exclusion Criteria, describe the study population and participant recruitment. The template also says the population should be appropriate for the clinical trial phase and for the development stage of the study intervention, meaning the drug, biologic or device being tested. She moves her material into the subsections and checks it against both points.